A research scientist works with Claude Code in VS Code through long conversations. He keeps scrolling back for one good explanation, forgets which options he chose when Claude asked him questions, and wishes he could see a choice before picking it.

Claude Code 2.1.286 added a VS Code feature for each of these. Bookmarks let him save Claude's responses and keep them in view in a Bookmarks side panel.

For his past choices, the questions Claude asks and his answers are now part of the conversation. After he answers a question card, a Questions row shows each question with his picks.

For deciding in the first place, question cards in the chat panel gained option previews. The highlighted choice's mockup or snippet shows beside or under the options, so he can look at it before he answers.